**How to undo an agent's file edits with the Python Claude Agent SDK**

File checkpointing lets an application revert file changes made during a session back to a specific checkpoint. It suits two situations: exploring different approaches to a problem, and recovering from unwanted modifications. The Python Claude Agent SDK gained it in version 0.1.15.

**1. Turn checkpointing on and choose the tools.** Set `enable_file_checkpointing` in `ClaudeAgentOptions`, the session's configuration object. The example also uses `tools`, added in version 0.1.12 to match the TypeScript SDK, which controls the base set of available tools.

```python
options = ClaudeAgentOptions(
    enable_file_checkpointing=True,
    tools=["Read", "Edit", "Bash"],
)
```

Besides an array of names, `tools` accepted `[]` to disable all built-in tools, or `{"type": "preset", "preset": "claude_code"}` for the default Claude Code toolset.

**2. Record message identifiers.** A rewind is addressed by a user message ID. Version 0.1.17 added a `uuid` field to the `UserMessage` response type, giving direct access to the identifiers that file checkpointing needs. Save the `uuid` of any `UserMessage` that marks a point worth returning to.

**3. Rewind.** Call `rewind_files(user_message_id)` with the saved `uuid`. Version 0.1.15 added this method to both `ClaudeSDKClient` and `Query`.

**Do not confuse the two `UserMessage` additions.** Version 0.1.22 added a second field to `UserMessage`, named `tool_use_result`. The value to pass to `rewind_files()` is `uuid`.

Because the method and the `uuid` field shipped in separate releases, following all three steps as written requires version 0.1.17 or later.